**How to diagnose subagent behavior after updating to Claude Code 2.1.327**

A subagent is an agent that works within a Claude Code session, and subagents can message each other as siblings. If one acts differently after the update to 2.1.327, match the symptom to the change.

1. **It asks for permission, or is refused, after a sibling's message.** A subagent resumed by a sibling's message now follows the session's permission settings. It may ask, and where nobody can answer it may be refused.

2. **It did not switch models after `/model`.** A subagent launched without a model stays on the model it started on when it is resumed. Running `/model` in between does not move it.

3. **It pauses briefly at start.** The first subagent on a model waits for that model's settings from Anthropic instead of starting without them. The wait lasts up to 1.5 seconds, or up to 10 seconds in the non-interactive `claude -p`. Restarted background subagents, and turns that start by themselves, also wait for plugins to load.

4. **Its progress summaries read differently.** In terminal sessions on Amazon Bedrock, Google Vertex AI and Microsoft Foundry, the summaries are written from short notes, not the whole conversation. This uses far fewer tokens.

5. **The Artifact publish prompt lacks "don't ask again".** The prompt no longer offers that option in subagents. It is also missing after a background task result, someone else's message or a compaction. If Artifact calls are refused altogether, check whether settings turned Artifacts off: the tool now refuses calls from that point, in sessions already running too.